**The remove button on a Claude for Government connector**

The remove button next to a connector on the Claude for Government **Connectors** card deletes that connector. It is withdrawn from every product when the change takes effect. If the deleted connector had been taking priority over an inherited connector with the same name, meaning one added at a level above such as the tenant, the inherited connector applies again.